HTTP status codes on one Claude Plugins API upload request (Create a plugin or Create a version) indicate whether the files were stored. After `400`, `401`, `403`, or `413`, nothing was stored, so fix the cause. After `429`, nothing was stored either; wait the time in `retry-after` and resend. A `503` carrying `error_code: "registration_pending"` means that the upload was stored. Any other `5xx`, or no response at all, leaves the outcome open, so find out what was stored before resending. These readings cover a single request, and an SDK call can send several.